Requests like "draft an AI policy", "we need an AI policy", "build an AI usage policy" or "our firm needs a GenAI policy" are the ones that the ai-governance-legal plugin, in Anthropic's claude-for-legal repository, routes to its drafting skill. A user may narrow the job with a hint like 'firm-wide', 'legal team only' or 'update existing', though no argument is required. That skill is policy-starter, invoked as:

```
/ai-governance-legal:policy-starter
```